Sixteen tools, each named with a `cb_` prefix, make up the tool set that Crunchbase publishes for its Claude marketplace listing. The largest group among them is the six `cb_expert` tools. Two have "query" in the name (`cb_expert_query_answer` and `cb_expert_query_domain`), two have "submit" (`cb_expert_submit_feedback` and `cb_expert_submit_search_feedback`), and the remaining pair are `cb_expert_build_search` and `cb_expert_resolve_entity`. All of them belong to Crunchbase MCP.